**Support triage guide: missing grant or missing route on Claude Platform on AWS**

A refused request on Claude Platform on AWS can mean that the caller lacks the AWS IAM action mapped to the route, which a policy change fixes, or that the route has no mapping, which no policy fixes. These four tickets show how to sort them. Action names take the `aws-external-anthropic:` prefix.

*Ticket 1: "I have get, list, create, update and delete on webhooks, but regenerating the secret fails."* This is a missing grant. `POST /v1/webhooks/{id}/regenerate_signing_secret` is authorized by `RotateWebhookSecret`, which none of those five actions includes. CloudTrail files the route under Management events.

*Ticket 2: "`ListMemoryStores` works, yet I cannot list the memories in a store."* The caller needs `GetMemoryStore`. `ListMemoryStores` covers `GET /v1/memory_stores` alone, just as `CreateMemoryStore` covers only `POST /v1/memory_stores`. Reads of one store and of its `/memories`, `/memories/{id}`, `/memory_versions` and `/memory_versions/{id}` routes all fall under `GetMemoryStore`. Memory store routes are Data events.

*Ticket 3: "With `GetEnvironment` I can open work items, but polling is refused."* The behavior is correct. That action reaches `GET /v1/environments/{id}`, `GET /v1/environments/{id}/work`, `GET /v1/environments/{id}/work/{work_id}` and `GET /v1/environments/{id}/work/stats`. The poll route requires `ProcessEnvironmentWork`.

*Ticket 4: "My role has `aws-external-anthropic:*`, and an Admin API call is still refused."* Check which route was called. Only the workspace, external key, telemetry destination, and Usage and Cost Analytics API routes of the Admin API exist on this platform. The gateway denies any public API route that has no IAM action mapped to it.